"Democratizing AI scientists with ToolUniverse" is the tagline of a plugin in the Claude marketplace on claude.com. The phrase frames a goal of opening up AI scientists to more people, and it names the plugin it describes. Someone browsing Claude's marketplace who comes across this line is looking at the listing for the ToolUniverse plugin.